**Changing one browser member and leaving the rest alone**

A developer who wants to adjust only `screenshot` in the Claude API browser tool family does not have to restate settings for `navigate`, `left_click` or any other member. Overrides are sparse: defaults stay in force for each member whose key is absent, and the keys themselves are optional and nullable. The field that carries these per-member overrides is `configs`, found on the `browser_toolset_20260801` entry in the beta Messages endpoint (POST `/v1/messages`). When nothing needs overriding, the whole object can be left out:

```json
{"type": "browser_toolset_20260801"}
```